**Repository variables for the `checkout` hook**

Three variables tell the `checkout` lifecycle hook, the script replacing a Claude Code self-hosted runner's clone and fetch, what to retrieve:

- `CLAUDE_RUNNER_REPO_URL`: the URL to clone, with any `--git-host-rewrite` and `--git-ssh-rewrite` already applied.
- `CLAUDE_RUNNER_REPO_REF`: the requested revision, which is a branch, tag, commit SHA, or full reference like `refs/heads/<branch>` or `refs/pull/<number>/head`. An empty value means the default branch.
- `CLAUDE_RUNNER_CHECKOUT_PATH`: the absolute path where the working tree must be left.

Self-hosted environments are in public beta on Team and Enterprise plans.